Staff at an online antiques auction site disagree about the short reasons that Claude gives with each routed ticket. One agent finds them helpful, another calls them vague, and the developer cannot tell whether prompt edits improve them.

An explainability score gives the debate a number. It evaluates the quality and relevance of Claude's explanations for its routing decisions, and the scores come from human raters. They rate each explanation on a scale, with 1–5 as one example, and the goal is an average score of 4 or higher.

The developer collects a batch of routed tickets with their explanations, asks several agents to rate each one, and averages the results. Repeating the exercise after a prompt change shows whether the average moved. The score concerns the explanation, so the site measures routing accuracy, the share of tickets correctly assigned on the first try, separately.